With dynamic workflows in Claude Managed Agents (beta), you describe the work and the agent that the session runs writes the workflow, a program that runs other agents, collects their results, and combines them. No fixed layout applies, since every workflow has its own phases (named stages) and its own agents. This lets the agent accept a task too large for one conversation, for example a review of hundreds of documents.